"Elegant simplicity" is the name of a principle behind Base44's architecture, as presented in the description of the Code w/ Claude 2026 session on Base44. According to that description, the principle kept the architecture intentionally boring. The stated purpose was to let Claude Code keep up at every step as the company went from one engineer to hyper-growth. The talk goes deep on this principle alongside the patterns used at each phase.